**I assumed that disabling our key freezes everything in Claude, so re-enabling picks up exactly where we left off. Right?**

Only partly. Re-enabling a customer-managed encryption key (CMEK), or restoring Anthropic's access to it, does bring back access to the data that the key protects. It isn't a freeze, though, because of two limits.

First, requests that failed while the key was disabled aren't retried. If your application needs those results, it has to send the requests again.

Second, disabling the key doesn't pause retention periods. They keep running the whole time the key is off, so the disabled time counts toward them as usual. Take both limits into account when you decide how long to leave the key disabled.